**Bringing Office add-in activity into the monitoring stack**

Priya runs IT operations at a freight company where staff use Claude inside Excel, Word, PowerPoint and Outlook. When something odd happens, she asks colleagues to paste what they typed into a ticket, though every other system already reports to her team's monitoring platform.

Claude for M365 can route its audit trail to a custom OpenTelemetry (OTEL) collector, a telemetry endpoint that the organization operates. The trail includes prompts, tool inputs and outputs, and document references. Priya's company then controls retention and encryption and can feed the data into a SIEM or observability platform. Traces arrive over OTLP/HTTP at `{your_url}/v1/traces`; gRPC is not supported.

The capability is available to Claude Enterprise organizations and to direct-provider deployments on Amazon Bedrock, Google Cloud Vertex AI, Microsoft Foundry, or an LLM gateway.